An etymology newsletter runs a weekly reader poll and wants Claude Opus 4.5's pick as one character for a scoreboard. So far the developer has been digging the letter out of a paragraph.

A prefill, which is an `assistant` message placed last in `messages`, can stop right before the letter so that Claude writes the letter first. In Python with the Claude Messages API:

```python
message = anthropic.Anthropic().messages.create(
    model="claude-opus-4-5-20251101",
    max_tokens=1,
    messages=[
        {
            "role": "user",
            "content": "What is Latin for ant? (A) Apoidea, (B) Rhopalocera, (C) Formicidae",
        },
        {"role": "assistant", "content": "The answer is ("},
    ],
)
```

The response's `text` is `C`, usage shows one output token, and `stop_reason` is `max_tokens` because the limit of `1` ended the response. A longer answer needs a higher `max_tokens`. Only Claude 4.5 and earlier models that aren't retired accept a prefill, and Claude Opus 4.5 is deprecated on Anthropic-operated platforms.